**Choosing the size of a task in a long-lived harness**

Request-building code that has picked up features over time tends to alter sent history in more than one place at once: the system prompt is re-rendered, say, while a per-turn reminder is also stripped. On Claude Fable 5.2 and other Claude API models with preserved thinking, such edits invalidate earlier reasoning, and overlap on a single request is the usual case. The overall break pattern is the wrong unit for a task here. Each task should instead cover one edit made at one code location, a unit known as the attribution line.